**`--verbose`, Ctrl+O and scrolling**

`--verbose`, or `-v` for short, makes the terminal view of `ant beta:sessions connect` (`ant` CLI 1.32.0 or later) start with detail visible. Detail covers tool inputs and results, token usage, and status events of the Claude Managed Agents session, and Ctrl+O toggles it. Page Up and Page Down move through the transcript. Scrolling up pauses live following until you press End.

```bash
ant beta:sessions connect sesn_011CZkZAtmR3yMPDzynEDxu7 --verbose
```